# Questions and answers: what generated context does for retrieval

These answers draw on the Claude Cookbook's contextual retrieval guide (September 13, 2024), in which Claude writes a brief description placing each chunk within its document.

**What changed when that description was added before embedding?**
In the guide's codebase evaluation, retrieval failures dropped by about 30-40% across all k values. The measure was Pass@k, which asks whether the correct result is among the first k retrieved.

**Where was the effect largest?**
Pass@5 improved the most. The guide took this as a sign that relevant contextualized chunks rank higher and are not merely retrieved more frequently.

**Is the description useful only for embeddings?**
No. The same text is reused for keyword search in a technique called Contextual BM25.

**What is BM25?**
It is a probabilistic ranking function for keyword relevance. Compared with TF-IDF, it also accounts for how long a document is and for term saturation. Elasticsearch and other production search engines make wide use of it.

**What makes the BM25 search "contextual"?**
It looks at two texts per chunk, the raw chunk and its generated description. A keyword that appears in only one of them can still produce a match. The guide's Python code defines both as searchable text fields in the Elasticsearch mapping:

```python
"content": {"type": "text", "analyzer": "english"},
"contextualized_content": {"type": "text", "analyzer": "english"},
```

For example, a chunk whose code never uses the phrase "differential testing" could still match that query if its generated description contains it.